Seeing zero open runs at one moment does not settle whether a Claude Managed Agents (beta) session is finished. The agent may look at what a finished run returned and launch a further one. For that reason, repeat the open-run check instead of trusting an earlier count. Each new workflow run (one execution of an agent-written, multi-agent program) is announced by a `workflow_run.created` event, which is what your client should keep watching for.